An internal dashboard at a travel-booking company forecasts Claude spending across several models. Its formula prices all reused prompt content at a tenth of normal input, and the forecast runs high for every model in use except Claude Haiku 5.5.

Reused content under prompt caching is billed as a cache read, and that price is a share of base input that differs by model.

| Cache read price | Models |
| :-- | :-- |
| 2.5% of base input | Claude Fable 5.2, Claude Mythos 5.2, Claude Fable 5.1, Claude Mythos 5.1 |
| 5% | Claude Opus 5.6, Claude Opus 5.5, Claude Sonnet 5.6, Claude Sonnet 5.5 |
| 10% | Other models, such as Claude Haiku 5.5 |

The dashboard needs a per-model lookup. For example, 5% of Claude Sonnet 5.6's $2 per million tokens is $0.10, while Claude Haiku 5.5 reads cost $0.01 per million tokens for prompts up to 100,000 tokens.